Three sales tasks each have a ready-made skill in one Claude plugin: enriching a contact, prospecting from an ideal customer profile (ICP), and loading contacts into an outreach sequence in one shot. The skills string multiple Apollo APIs into complete workflows, and the marketplace listing claims that this removes manual steps and tab switching. The plugin that offers these 3 pre-built skills is Apollo, the Apollo.io integration for Claude Code and Cowork.